How do you get started if you want workload authorization grants, the beta feature that gets each agent its own OAuth access token? Grants belong to self-hosted Claude Managed Agents, so you first need access to that product, and the request goes to your Anthropic account team. Check whether a Claude Console organization that you're a member of was given access earlier. If so, sign in to the Console and switch to it.